**We're a government-owned research lab, so we skip registration details like any public body, correct?**

No. Public bodies such as government agencies can omit registration details in the Enterprise Frontier Safeguards (EFS, in beta) application, but that allowance doesn't extend to you. A lab, enterprise, or fund that a government owns or controls still provides them, and so does a separate legal entity. Ask your legal team for the registration country, number, and date.

A related point applies to government agencies themselves. If Anthropic's Verification Portal asks an agency for a business check, the agency should talk to its account team or Anthropic support before beginning that check.